The "Fast Routing Questions (Ask First)" list opens the Zoom plugin's reference "Forum-Derived Top Questions (Video SDK)", part of Anthropic's knowledge-work-plugins repository. It names what to ask a Zoom Video SDK developer before anything else. One question is the platform: Web, React Native, Flutter or Linux. Another is the UI style: UI Toolkit or Custom UI. A third is what the developer is building, for example a 1:1 call, group session, audio-only room, screen share or recording.